**Q: Hey all, we might move from Claude Fable to Claude Mythos at the same version. Do I need to redo all our advisor tool pairings?**

You don't. For pairing purposes in the advisor tool (beta, type `advisor_20260301`), Fable and Mythos are interchangeable when the version matches, whether that is 5, 5.1 or 5.2.

This holds in both roles. As the executor (the top-level `model` that performs the task), Claude Mythos 5.1 accepts exactly the advisors that Claude Fable 5.1 accepts. As the advisor (the `model` inside the tool definition), `claude-mythos-5-1` can advise every executor that `claude-fable-5-1` can. The two can also advise each other.

Changing the version is what alters the pairings: a Fable or Mythos 5.2 executor accepts neither 5.1 model as advisor.